# Four misconceptions about keeping a Claude API prompt cache warm

Prompt caching reuses a request prefix only when it matches an earlier one exactly. Several plausible beliefs conflict with that rule.

**"A small edit to the system prompt is harmless."** Any change to the top-level system prompt content invalidates the system cache and the messages cache behind it. New instructions belong in a message of the form `{"role": "system", "content": "..."}` appended to the conversation. Supporting models, such as Claude Opus 5.5 and Claude Sonnet 5.6, accept it with no beta header.

**"Deleting last turn's reminder keeps the transcript clean."** Injecting a reminder and removing it on the following request alters the prefix and breaks the cache. With the beta header `mid-conversation-system-clear-at-2026-08-21`, on the models that take mid-conversation system messages, send the reminder as a turn-scoped system message carrying `clear_at: "next_user_message"` and never remove it. Without that beta, place a text block after the `tool_result` blocks in the user message and leave the earlier copies where they are.

**"Thinking blocks are portable between models."** A block keeps the cache intact when it is passed back unchanged to a model that can read it. Blocks produced by Claude Fable 5.2 or Claude Mythos 5.2 are unreadable to every model released earlier. Replay them to one of those, and the API drops them, changing the messages cache from that point.

**"Every invalidating change has a workaround."** A model switch has none, because each cache is scoped to one model. An agent that wants a cheaper model for part of its work should run its main loop on a single model and give the cheaper sub-tasks to a subagent.